**Solving a specific problem with steps fixed in advance**

Suppose an application calls Claude several times in a planned order: first to describe an image of a part, next to model that part, and later to grade the result. The problem is specific, and the steps were predetermined by the developer instead of being worked out by Claude. A chain of Claude calls organized this way is known as a workflow.